`credential_host_restricted` points to a network rule of the organization. Claude Tag's Create Bundle Credential endpoint (beta, `POST /v1/organizations/claude_tag/bundles/{bundle_id}/credentials`) returns this code in `error.details.error_code`, with HTTP status 400, when such a rule covers a host in the request. The rule may block requests to that host, or it may require approval for them; either case produces the error. The endpoint's job is to add a secret for an outside service to a Bundle.